**Q: I've been writing prompts for a while, and the customer support bot lesson is the one I care about in Anthropic's "Real world prompting" course. The lessons stand alone, so I can jump straight there, right?**

The lessons don't stand alone. Anthropic recommends starting "Real world prompting," a five-lesson course in the anthropics/courses GitHub repository, from the beginning with the "Prompting recap" lesson. The stated reason is that each lesson builds on key concepts taught in previous ones. "Customer support bot prompt walkthrough" is the fifth and last lesson, so it follows "Prompting recap," "Medical prompt walkthrough," "Prompt engineering process" and "Call summarizing prompt walkthrough." The whole course is designed for experienced developers who already have some exposure to prompt engineering, and Anthropic addresses its recommendation to begin with the recap to that same audience.